`enabled: true` on `web_search` and `web_fetch` is required on a Claude Managed Agents (beta) agent whose job reads live web data, such as current prices. It is not sufficient when the environment uses `limited` networking: the two tools then reach only the hosts in `allowed_hosts`, and with none listed they return no page or search result. The sites that the job reads have to be listed there, and each listed host is also open to the sandbox. The TypeScript toolset entry:

```typescript
{
  type: "agent_toolset_20260401",
  default_config: { enabled: true, permission_policy: { type: "auto" } },
  configs: [
    { name: "web_fetch", enabled: true },
    { name: "web_search", enabled: true },
  ],
}
```